**Marks and limits in an html-plan `doc-machine`**

In `doc-machine`, the lifecycle block of the html-plan plugin, the `+` and `-` marks work on arrows only. `+` is for an arrow that hangs on a decision, and if the whole machine is new, nothing is marked.

```
failed    -cancel-> cancelled : Cancel
+ failed  -retry->  sending   : retry ×3
```

Pack, the step that bundles the page into a single file, refuses states that cannot be reached and dead ends that are not `final`. A machine should be kept to 8 states.